**One agent function for models with and without effort**

An agent that is tested across several Claude models may need to send reasoning settings to some and not others. The August 9, 2026 Claude Cookbook cost optimization guide handles this in the Anthropic Python SDK by checking the model first, since its code comment states that Haiku accepts neither thinking nor effort. Every other model gets adaptive thinking through `thinking` and an effort level, such as `"high"`, through `output_config`. `HAIKU` below is the notebook's constant for its Haiku model.

```python
extra = {}
if model != HAIKU:
    extra |= {"thinking": {"type": "adaptive"}, "output_config": {"effort": effort}}
r = client.messages.create(model=model, max_tokens=4096, messages=messages, **extra)
```